`ALLOWED_AGENT_IDS` must be set before anything is deployed on the HTTP path of the Managed Agents MCP server (TypeScript) quickstart, according to the project's CLAUDE.md. The HTTP path is the one used to connect claude.ai through a custom connector. The same instruction tells Claude not to skip "What the token can reach" when it walks a user through that path.